# Style Guide: Labeling Numbers in a Claude API Latency Report

Figures in the report of a measured latency search (many latency changes for a Claude API workload, weighed on an eval) rest on different amounts of evidence, and the labels show which. A full pass runs configurations over the whole eval, less any tasks set aside, with the baseline (the current setup) among them.

| Situation | Wording |
|---|---|
| A result with fewer than three full passes | provisional |
| Another configuration left at one pass | indicative |
| A kept change never removed before the search ended | its own measured ratio, labeled as such |
| The baseline is both results | "no changes recommended" |

**Counting passes.** Three full passes are expected of each result and of the baseline. The final re-run is one of them, and a pass run to remove kept changes adds to the count of every configuration it included. Configurations that are neither a result nor the baseline carry no such requirement.

**The main comparison.** Place the two results, their ties and the baseline side by side, with seconds at the chosen percentile, the second wait if there is one, quality, cost per task and the number of full passes. Under each result, give every kept change's share.

**Gaps.** A missing share is not a reason to spend: nothing more is billed just to fill in the report. If the user called a stop, billing ends there and the report gives what stands.

**Work left undone.** However the search ended, list the levers not tried, the configurations not run and the combinations not crossed. Give each one its expected size and the cost to test it.